Website Auditor, a Claude marketplace plugin that checks how a website shows up in AI assistants and runs a technical site audit, provides 14 tools. In the order of its listing, they are `get_sample_audit`, `get_ai_visibility`, `run_audit`, `get_changes`, `compare_competitors`, `track_site`, `untrack_site`, `list_tracked_sites`, `get_monitoring_status`, `get_benchmark`, `get_recommendations`, `generate_schema`, `get_report` and `check_upgrade_status`.